Friday at noon, a cinema chain's scheduler was supposed to switch staff over to a showtime-planning plugin build that had been uploaded on Tuesday. Nothing needed uploading, yet the switch was refused and staff were not moved to the new build.

In the Plugins API for Claude Enterprise, the served version is the version that members receive. Promoting a newer version and rolling back to an older one are both changes to it, made with `POST /v1/organizations/plugins/{plugin_id}`. The chain uses a customer-managed encryption key, and while that key is unavailable a served-version change returns `400` with `cmek_key_disabled` or `cmek_key_network_blocked`. The block applies in both directions, even for versions that are already stored, and a `503` is possible too. The scheduler should mark the switch as not done and run it again after the key is restored.